The processing queue of Claude's Message Batches API has a limit that is counted in batch requests. A batch request is a part of a Message Batch, so the count rises by one for every item in a batch and a batch holding thousands of items counts thousands of times. Each batch request keeps its place in the processing queue until the model has successfully processed it.